Pieces for the call, one whole event for the result: that is how a tool that Anthropic runs shows up in a Claude API stream. No separate channel is involved, because these events travel in the ordinary server-sent events (SSE) flow. The result block is complete in its `content_block_start` event and has no deltas. The call, when Claude makes it directly, follows the client `tool_use` pattern of `content_block_start` and then `input_json_delta` events, and its block type is `server_tool_use`.